Claude's browser use tool is built for work on webpages. It gives Claude three abilities: going to pages, reading their content, and interacting with them. From Anthropic's Python SDK or TypeScript SDK, you run it through the browser toolset class, which is in beta. The SDK runs the loop and your configured checks, while you supply the browser and a driver that operates it.